**Question:** Writing a change ticket for the identity team. SPIRE and its OIDC Discovery Provider are already deployed. What should I ask them for so that one service can call the Claude API?

**Answer:** For Workload Identity Federation with Anthropic, the SPIRE side needs three items:

1. A `jwt_issuer` on SPIRE Server that matches the discovery URL. This setting becomes the `iss` claim in issued tokens.
2. A registration entry for the workload that calls the Claude API.
3. A way for that workload to fetch a JWT-SVID (a signed JWT with its SPIFFE identity) using the Anthropic audience, `https://api.anthropic.com`.

That list assumes the discovery provider is publicly reachable over HTTPS for `discovery` mode. The service account, federation issuer and federation rule are separate work on the Anthropic side, in the Claude Console.